A key confined to one workspace can't read an organization's daily Claude Code usage metrics, and that holds for workspace keys as well as any other key with single-workspace scope. These metrics come from endpoints that require Admin API credentials, such as a Console Admin API key, an access token with the `org:admin` scope, or an organization-scoped personal or service account key. The service enforcing this requirement is the Claude Code Analytics API, one piece of the Admin API.